**Will Claude check with me before it saves to my design system?**

*Sometimes it prompts, sometimes it doesn't. What's the rule in Claude Desktop on 3P?*

Where you ask, your version, and when you added the design system all matter. Asking Claude to change a design system you added on the computer requires Claude Desktop 20.10192.0 or later. From there:

- **A task in Manual mode:** Claude asks before the task's first save. In 20.24353.0 or later, it also asks at each later save until you choose **Allow for this task**.
- **A chat:** Claude saves without asking.
- **A design system added before 20.10192.0:** Claude asks before every save, and that includes chats.

So a prompt in a chat points to a design system that you added on an older version.